A finance team lead wants a plugin that knows her close checklist, reads from the company database, and checks something automatically whenever a file is written. She can't tell which building blocks those wishes require.

Phase 2, Component Planning, of the create-cowork-plugin skill in Anthropic's knowledge-work-plugins repository sorts such needs into four types. Skills hold specialized knowledge that Claude loads on demand, or user-initiated actions, so the checklist fits there. MCP servers integrate external services such as databases, APIs and SaaS tools. Agents, marked uncommon, handle autonomous multi-step tasks like validation, generation or analysis. Hooks, marked rare, make something happen automatically on certain events, such as enforcing policies, loading context or validating operations, which matches her write check. Claude works these out from the discovery answers.